**Finding out what switched a plugin back on**

Aiko supports a research lab's machines. A scientist complains that a Claude Code plugin she switched off in `~/.claude/settings.json` still runs. Aiko's first plan is to open every config file on the computer and compare them by hand.

Claude Code already reports the answer. When a plugin disabled in the user's file loads anyway, two places show this notice along with the settings source that re-enabled it:

```
Disabled in ~/.claude/settings.json but still loads
```

One place is the `/plugin` command inside Claude Code. The other is this command:

```
claude plugin list
```

Aiko runs either one and reads the source shown with the notice. That source might be a managed `enabledPlugins` entry, meaning the organization's managed settings force-enable the plugin, which tells her where the override lives without a manual search.